A React Native team that wants its own interface and its own controls in a Zoom Video SDK session fits a pattern described by the Zoom Plugin, a partner-built plugin for Claude. The session UI/UX is custom-built, and in-session interactions run through two features of the SDK, chat and the command channel. The plugin's Video SDK reference for React Native names this scenario the branded mobile collaboration app.